**Holding the simulated user constant**

Keeping the simulated user constant is the reason one flag never changes in the tau2-bench sweep of Anthropic's "Picking the Right Model" workshop. Sierra's benchmark pairs a tool-calling agent with a simulated user, and the sweep moves through a model x thinking x effort grid. For every cell of that grid, the workshop's `TAU_BENCH_SETUP.md` guide says to change the agent's model through `--agent-llm`, while the user side stays on Haiku, `anthropic/claude-haiku-4-5`, through `--user-llm`.

```bash
tau2 run --domain airline --agent-llm anthropic/<MODEL_UNDER_TEST> --user-llm anthropic/claude-haiku-4-5 --num-tasks 20 --num-trials 1
```